**`match_subject_prefix` on an Idira SWA token exchange with the Claude API. Fix?**

Look at the `sub` claim in the JWT-SVID, the short-lived token from Idira Secure Workload Access (SWA). Check whether it is the SPIFFE ID of your workload, or of spiffe-helper, the tool that keeps a current JWT-SVID in a file for it. When it is one of those, edit `subject_prefix` on your Workload Identity Federation rule so that it matches. The two IDs can differ, so a workload that fetches tokens itself through a token provider function needs a rule matching its own SPIFFE ID.